"How Anthropic enables self-service data analytics with Claude" is an article that Anthropic published on June 3, 2026, filed under the product Claude Code. Its five authors are Josh Cherry, Clement Peng, Johanne Jiao, Justin Leder and Chen Chang. The article offers best practices for data teams that work with large language models (LLMs). The authors say they developed these practices after meeting with dozens of Anthropic's top Claude Code users and seeing many design patterns for analytics agents.